The suffix `/events/stream` belongs to the session-level stream of Claude Managed Agents (beta) and to nothing else. Appending it to a thread path yields an endpoint that does not exist:

```
GET /v1/sessions/{id}/events/stream                     (session stream)
GET /v1/sessions/{sid}/threads/{tid}/stream             (thread stream)
GET /v1/sessions/{sid}/threads/{tid}/events/stream      (does not exist, 404)
```

A 404 on a stream URL can come from a wrong path like the third one, from a wrong ID, or from a request that carries no managed-agents beta header.